**Q: I'm seeing `Could not confirm that working directory "<cwd>" is the directory that this command was permission-checked in` from Claude Code, and earlier something about a location that `no longer leads where it did`. Do I need to rework my permission rules?**

The fix for these two errors is simpler than that: ask Claude to try again. In the longer message, `<cwd>` is replaced by the working directory's path, and Claude Code is saying that it couldn't confirm this is the same directory in which the command's permission check took place. An error containing `no longer leads where it did` has the same remedy, so a short prompt such as "Try that again" is the step to take for either.